What should an application do when it ran Claude's tool calls in parallel and one of them started before the call it depended on had finished? It reports the failure as it occurred. Models that support parallel tool use on the Claude API, such as `claude-sonnet-5-6`, issue the failed call again on the following turn. The report takes the form of a `tool_result` block whose content is the tool's natural error message and whose `is_error` field is `true`.